Sometimes the privileged profile is the only one the `ant` CLI has, leaving nothing to switch to with `ant profile activate` once a Claude API admin login has made it active. In that single case the remedy is wiping all profiles together with their credentials. The command is `env -u ANTHROPIC_BASE_URL ant auth logout --all`. Whenever a second profile exists, activating it is the right step instead.